**Q: We run Claude Desktop on a third-party inference deployment. Laptops can reach an IPv6-only server, but Cowork's tools can't. Is there a switch?**

Turn on `coworkVmIpv6Enabled`, a setting that Claude Desktop v1.52386.0 (2026-09-10) added for third-party (3P) deployments. It gives the Cowork workspace VM (virtual machine) an IPv6 address and route, so the agent's tools can reach IPv6-only hosts through the device's own IPv6 connectivity. The setting works on macOS and Windows and is off by default. Enabling it does not widen what the tools are allowed to contact: `coworkEgressAllowedHosts` still decides which hostnames they may reach, so your server's hostname has to be permitted there as well.